A network drive that was mapped after the sandbox started, or that was unreachable when it started, gets partial support in Claude Desktop on third-party (3P) on Windows. The sandbox is the VM in which the agent runs code. The agent's file tools still work in the attached folder, but its shell commands cannot reach the drive. Before running a script or build against those files, copy them to a local folder.